How can software tell that a support question and a help article are about the same subject? One way is to convert both into numbers and measure their semantic similarity. Those numerical representations of text are called text embeddings. The same technique that serves search also supports recommendations and anomaly detection. An application built with Claude gets its embeddings from an outside vendor, Voyage AI by MongoDB being one option, since Anthropic offers no embedding model.